**Q: In the Slack × Claude Managed Agents quickstart, re-running the provisioning command updates my existing agent instead of making a duplicate, correct?**

Correct. From the quickstart directory, with ant 2.0 or later, provisioning and the server are two commands:

```bash
ant apply --yes agents environments
bun run dev
```

The first creates the agent from `agents/slack-assistant.md` and the environment from `environments/slack-assistant.yaml`. It records their IDs in `claude-lock.json`, the file that `src/resources.ts` reads. On re-runs, it pushes your file edits onto those same resources. The second command, `bun run dev`, runs the bridge's server.